**Making tool JSON follow your schema on the Claude API**

A developer who defines a tool for the Claude API, for example from the Anthropic Java SDK, supplies a JSON schema among the input parameters and may want the JSON that comes back to conform to it. Tool use, the feature that lets responses request calls to external tools and functions, has a mode that makes the output follow the supplied schema. That mode is called "strict" mode.